**I assumed the Anthropic Go SDK's tool runner works through tool calls one after another. If Claude asks for the weather in three cities in one message, do I need my own goroutines to speed that up?**

You don't. When Claude requests multiple tool calls in a single message, the runner from `client.Beta.Messages.NewToolRunner` executes them in parallel using an `errgroup`. The calls run concurrently for better performance, context cancellation is handled properly, and the results are returned in the correct order.

The SDK's self-hosted managed-agents helpers have a different default: there, calls run one at a time unless you pass a higher `MaxConcurrentCalls`.